**The `VALUE` field-reading pattern**

`VALUE=$(echo "$FRONTMATTER" | grep ... )` is the plugin-settings skill's bash pattern for reading a single field from frontmatter that was already extracted from a Claude Code plugin's `.local.md` file into `$FRONTMATTER`. The skill belongs to the plugin-dev toolkit in anthropics/claude-plugins-official. `grep` finds the line that begins with `field:`, the first `sed` strips the key, and the second `sed` removes surrounding double quotes. `field` stands for the setting's name.

```bash
# Read field
VALUE=$(echo "$FRONTMATTER" | grep '^field:' | sed 's/field: *//' | sed 's/^"\(.*\)"$/\1/')
```